**Publishing a shareable document without leaving a Claude conversation**

Someone working with Claude may want to turn content into a document that other people can open through a link, and to do so while staying in the chat. The Claude marketplace on claude.com lists a plugin for this purpose. It handles both the publishing and the later management of shareable documents directly from Claude, with no need to exit the conversation. That plugin is called grtwo-docs.